**`betas` and `block_binding` in a Python test loop**

`betas=["thinking-binding-controls-2026-08-01"]` enables `block_binding` and `input_transformations` in the Anthropic Python SDK's beta Messages method. This Claude API program calls `claude-opus-5-6` each turn, appends `response.content` as the assistant message, adds a system prompt only on the last turn, and prints each `thinking_dropped` entry's `type`, `path`, and `reason`.

```python
import anthropic

client = anthropic.Anthropic()
user_turns = [
    "How many positive integers below 500 have exactly 6 positive divisors?",
    "How many have exactly 8?",
    "How many have exactly 10?",
]
messages = []
for turn, user_turn in enumerate(user_turns, start=1):
    messages.append({"role": "user", "content": user_turn})
    response = client.beta.messages.create(
        model="claude-opus-5-6",
        max_tokens=16000,
        thinking={
            "type": "adaptive",
            "block_binding": {"prefix_mismatch_behavior": "drop_block"},
        },
        system="Answer briefly." if turn == len(user_turns) else anthropic.omit,
        messages=messages,
        betas=["thinking-binding-controls-2026-08-01"],
    )
    messages.append({"role": "assistant", "content": response.content})
    entries = response.input_transformations or []
    for entry in entries:
        if entry.type == "thinking_dropped":
            print(entry.type, entry.path, entry.reason)
```